A developer on Mei's team sent her a file ending in `.mcpb` with the message "this lets Claude use our internal parts catalog." Mei works in purchasing and has never seen that file type.

It is a desktop extension: a local MCP (Model Context Protocol) server packaged with MCPB (MCP Bundles) that runs on her computer inside Claude Desktop. Signed in to claude.ai in the Claude desktop app, she installs it this way:

1. Go to **Settings > Desktop app** and select **Manage** next to **Extensions**. If the **Settings** menu has an **Extensions** row, select that row instead.
2. Drag the `.mcpb` file onto the page. Claude opens a preview of the extension.
3. Select **Install**, then confirm.

The extension then appears in the list on the **Extensions** page. Her organization can limit which extensions she installs or turn them off, in which case **Extensions** doesn't appear in settings.